A crossword-puzzle company keeps test and production in separate AWS accounts, each with its own Claude Platform on AWS organization. While viewing test costs in the Claude Console, a developer searches the sidebar for a menu that would jump to production's numbers.

No such menu exists, because the Claude Console doesn't support organization switching for Claude Platform on AWS. To reach the production organization, she does the following:

1. Sign out of the Claude Console.
2. In the AWS Console, assume the IAM role for the production AWS account; it needs the `aws-external-anthropic:AssumeConsole` permission.
3. Open the Claude Platform on AWS page, select **Admin** or **Developer**, and click **Sign in**.

The Console then scopes to production. Going back to test means repeating the steps with the test account's role.